**Where in the Anthropic SDK repos does the Managed Agents worker code live? I want to read a working one before writing mine.**

The worker source is in the three `anthropics` repositories on GitHub, and it is the reference to use when you implement your own self-hosted worker for Claude Managed Agents (beta):

| Language | Repository | Path |
| --- | --- | --- |
| Python | `anthropic-sdk-python` | `src/anthropic/lib/environments` |
| TypeScript | `anthropic-sdk-typescript` | `src/lib/environments` |
| Go | `anthropic-sdk-go` | `lib/environments` |

A custom worker calls the Environments Work endpoints directly and has to do what those SDK workers do, such as acknowledging work items, sending heartbeats and downloading the agent's skills. Each path ends in `lib/environments`, and only the prefix differs.